**The proxy and IAM permissions in a secured cloud deployment**

The proxy in a secured cloud deployment of Claude Code or Agent SDK agents validates requests, enforces domain allowlists, injects credentials and forwards requests to external APIs. Envoy with its `credential_injector` filter is one example of such a proxy. All traffic is logged at the proxy for audit purposes. The agent's service account receives minimal IAM permissions, and sensitive access is routed through the proxy where possible.